A retired engineer who does number theory puzzles for fun has spent an evening on a statement about prime numbers, and nothing in his toolkit gets a grip on it. Making the problem bigger sounds like the wrong direction, yet that is one of the options in solver_heuristics.md, the solver heuristics file of Anthropic's math-olympiad plugin.

The file presents Pólya's "generalize" move under the name inventor's paradox: the more ambitious problem sometimes has more structure and is easier. Its example matches his case. "Prove for all primes" might be harder than "prove for all integers" if the integer case has a clean induction. The move is to ask whether the claim extends to all integers and, if so, whether it yields to induction there. The file's wording is "sometimes" and "might", so the broader problem is not guaranteed to be easier.